The Code Review Plugin, from Anthropic's claude-plugins-official repository, divides a pull request review among four kinds of agent. Two compliance agents check the changes against CLAUDE.md, the repository's guideline files, and the pair provides redundancy for those checks. One bug detector focuses on obvious bugs in the changes only. One history analyzer supplies context from git blame and history. Confidence scorers are the fourth kind, with one per issue so that scoring is independent.